**Q: We got Anthropic's MCP tunnels quickstart working yesterday. My lead wants to ship that exact setup to production since it already runs. Good idea?**

That setup was chosen for a different goal. The quickstart for MCP tunnels on Claude Platform (research preview; tunnels connect Claude to a private MCP server) pairs Docker Compose with manual credential provisioning because that combination is the shortest path for local testing.

Production deployments have their own guides from Anthropic: **Deploy with Helm** and **Deploy with Docker Compose**. Compose itself is therefore still an option in production, but follow the dedicated Deploy with Docker Compose guide for it instead of promoting the quickstart files as they are.